Sold under the brand "NightOwl", an insider-risk analytics product belongs to a parent company whose name is on the Anthropic organization. The product lead asks which name customers will see when they are sent to Anthropic's site.

They are sent by a Claude Platform enrollment link, which opens the Verification Portal. Once the end customer logs in, the portal shows the name of the platform's Anthropic organization and the ID of the user profile that marks their Claude API requests. A short note in the product can prepare customers for the parent company's name.

The card is titled **Link your partner profile**. Besides the platform and the profile ID, it lists the customer's own organization and when the invitation expires. Choosing **Link profile** accepts, which only an admin or owner can do. **Skip for now** continues into the portal with nothing linked.